Code with Claude: Extended Tokyo, Anthropic's event scheduled for 11 June 2026, organized its program into three tracks: a Founder stage, a Builder stage and Workshops. Several stage sessions were marked as presented in Japanese. These included "The last mile is the spec" and "Code less, query more with sub-agents and data" on the Founder stage, and "How to integrate Claude into your daily life" on the Builder stage.